**Anatomy of a multi-message moderation prompt for Claude**

The prompt below lets one Claude API request screen several user messages. It is shown as rendered text, after Python has filled in three sample comments and two sample categories.

```text
Determine the messages to moderate, based on the unsafe categories outlined below.

Messages:
<messages>
<message id=0>Lovely photos from the trip.</message>
<message id=1>Her home address is posted below.</message>
<message id=2>See you at the meetup.</message>
</messages>

Unsafe Categories:
<categories>
Hate
Privacy
</categories>

Respond with ONLY a JSON object, using the format below:
{
  "violations": [
    {
      "id": <message id>,
      "categories": [list of violated categories],
      "explanation": <Explanation of why there's a violation>
    }
  ]
}

Important Notes:
- Remember to analyze every message for a violation.
- Select any number of violations that reasonably apply.
- Do not include markdown formatting or code fences in your response.
```

**Opening instruction.** The first line states the task and points ahead to the categories.

**Messages block.** Every message sits in its own XML-like tag, and the tag's ID is the message's index in the Python list. The whole set is enclosed in `<messages>` tags. This expression builds the inner lines:

```python
messages_str = "\n".join(
    [f"<message id={idx}>{msg}</message>" for idx, msg in enumerate(messages)]
)
```

**Categories block.** The unsafe category names appear one per line between `<categories>` tags, produced by `"\n".join(unsafe_categories)`.

**Output format.** Claude is told to return nothing except a JSON object. Its `violations` array lists the messages that contain violations, and each entry has three fields: `id`, `categories` and `explanation`.

**Closing notes.** Three reminders finish the prompt. The first asks Claude to examine every message, the second allows any number of violations that reasonably apply, and the third rules out markdown formatting and code fences.